# How to look after background agent sessions in Claude Code

Background agent sessions in Claude Code are the sessions that you open and monitor through `claude agents`. Three releases in early June 2026 affected how you inspect, reopen and end them.

**1. Find out why a session is waiting.** Ask for machine-readable output:

```
claude agents --json
```

Claude Code 2.1.162 (June 3, 2026) added `waitingFor` to this output. The field showed what a waiting session was blocked on, for example a permission prompt. Read it before deciding what to do with a session that has stopped making progress.

**2. Reopen a session after an update.** With Claude Code 2.1.163 (June 4, 2026), background agent sessions began moving to a new Claude Code version in the background. Opening one after an update no longer meant waiting for a cold restart.

**3. End a session that is running shell commands.** Teardown happens through `claude rm`, through `claude stop`, or through the idle reap that clears inactive sessions. Claude Code 2.1.160 (June 2, 2026) improved all of these paths so that running shell subprocesses were sent SIGTERM before SIGKILL. That order let cleanup handlers run, which matters when a script in the session tidies up after itself on termination.

If `waitingFor` is absent from the JSON, run `claude --version` and check whether the installation predates 2.1.162.